**Staircase walk: the entry cell**

The staircase walk searches a grid of Claude model tiers (rows) and effort levels (columns) for the cheapest cell that clears a quality floor. It enters at the highest cost-plausible new-generation tier at low effort, the top-left corner. Only this corner gives an unambiguous walk, since a pass prunes in one direction and a fail prunes in the other. From the bottom-left corner, a fail leaves two uphill directions and no way to choose without probing both.